**A changed shell variable that Claude Code seems to ignore**

Suppose you change `API_TIMEOUT_MS` in your shell while a Claude Code session is already open, and the session carries on with the old value. This is expected, and the fix is to launch `claude` again from a shell that has the new value. The cause is timing: startup is the moment at which Claude Code picks up variables from the shell environment, so later edits wait for the following launch.